**Browser use tool deployment: container, profile and network**

Browser use (`browser_toolset_20260801`) is a client toolset in the Claude API, meaning your application runs each call through its own executor, the code that drives the browser. Put both the browser and that executor in a dedicated container or virtual machine with minimal privileges. Give the browser a fresh profile that holds no credentials, and cut off access to sensitive filesystems and internal networks. Any other tool that runs alongside the browser needs the same isolation.